Activity metrics are one of two categories that Anthropic suggests for measuring the success of a Claude Enterprise deployment; the other is impact. There are three activity metrics, each with a target and a measurement method:

- Weekly Active Users: 70% of licensed seats, measured in the Admin Dashboard.
- Messages per User per Week: 25+ messages, measured with Usage Analytics.
- Feature Adoption (Projects, Artifacts): 40% of active users, measured with Feature Analytics.

These are suggested targets, set during the change management and launch phase.